Restricting inference to the US does not involve picking a regional endpoint on Claude Models on Google Cloud (Anthropic managed). The location remains `global`, and Vertex AI's regional and multi-region endpoints are not mirrored here. The restriction is requested call by call and carries a 1.1x multiplier, identical to the Claude API's. Each request that should be US-only must set `inference_geo: "us"`.